A Claude Mythos model powers the scans in Claude Security, which is in beta on Enterprise plans. Users receive the findings but get no direct access to that model. Some subcomponents may run on other models when Mythos-class reasoning isn't required, for example enumerating a project directory. The chat with Claude inside each project is separate: it uses a model the team picks from those the organization allows.